Using as many subagents as the tool allows is not the goal when an orchestration mode starts in Anthropic's Python example for the Claude API. The model is told to size each workflow (a set of subtasks run by parallel agents through the Workflow tool) to the way the problem naturally divides. It is also told to favor an exhaustive, correct answer over a fast one, to use the tool for all substantive tasks, and to act alone only when a turn is conversational or trivial. `MODE_ENTER` carries those instructions, and its counterpart `MODE_EXIT` ends them:

```python
MODE_EXIT = (
    "Orchestration mode is off. The Workflow tool's standard opt-in rule applies again."
)
```